Scrolling through a vinyl-record marketplace redraws the listings, and the "Add to wantlist" button that Claude identified a moment ago no longer matches anything. The collector's app that drives the browser passes along a raw stack trace.

In the browser use tool (`browser_toolset_20260801`), Claude points at page elements with references such as `ref_3`. These are best-effort, and pages that re-render on scroll might not expose stable ones. When a reference is stale or unknown, the application can return error text that names it and describes the recovery:

```json
{
  "type": "tool_result",
  "tool_use_id": "toolu_01D7FLrfh4GYq7yT1ULFeyMV",
  "toolset_name": "browser",
  "is_error": true,
  "content": "Error: ref_3 is stale or not found on the current page. Re-read the page to get fresh references."
}
```

The first sentence identifies which reference broke, and the second gives Claude a next step. No `browser_state` block accompanies an error result.